An events company has Claude update 50 fields in a vendor PDF from a spreadsheet. A staff member proofreads every result by hand, because an update could target a field that doesn't exist or skip a required one. The procedure is an Agent Skill, with its instructions in `SKILL.md`, and the checking belongs inside it.

A Skill should include validation or verification steps for critical operations, plus feedback loops for quality-critical tasks. The "plan-validate-execute" pattern provides this. Claude writes its intended edits to an intermediate `changes.json` file, and a script validates that file before anything is applied. The workflow runs analyze, create plan file, validate plan, execute, verify.

Specific error messages from the script help Claude fix issues, and it can iterate on the plan without touching the originals. The pattern suits batch operations, destructive changes, complex validation rules and high-stakes operations.